`IChatClient` doesn't originate in the Anthropic C# SDK. The interface belongs to the `Microsoft.Extensions.AI.Abstractions` library, and the SDK supplies an implementation of it. That implementation lets both `AnthropicClient` and `Anthropic.Services.IBetaService` be used with other libraries that integrate with those core abstractions. One such library is the MCP C# SDK (`ModelContextProtocol`), whose tools can be used directly with an `AnthropicClient` exposed as an `IChatClient`.